Three features share one Claude API organization at a freight-customs startup: live chat, overnight document classification and tariff lookups on a different model. With the Pricing page unreachable, the developer divided all spend by all tokens and got a price that describes none of them.

Realized rates from the Usage and Cost Analytics API need identical grouping on both sides of the division. The base dimensions are `model` and `service_tier`:

```
GET /v1/organizations/analytics/usage?group_by[]=model&group_by[]=service_tier
GET /v1/organizations/analytics/cost?group_by[]=model&group_by[]=service_tier&group_by[]=token_type
```

Wherever price varies by `context_window`, `speed` or `inference_geo`, that dimension is added to both reads too. The `/cost` read carries one extra dimension, `token_type`, to match amounts with token counts. The developer sets the same `starting_at` and `ending_at` on UTC midnights, discards `priority` rows because their token cost reads zero, and divides cents by tokens within each group.